While rehearsing a deploy script for a fitness-coaching app, a developer accidentally published a half-finished revision of the custom skill its agent uses for workout plans. He wants to inspect that one revision and remove it, and he hesitates because the only delete call he knows targets the whole skill.

The Claude Skills API gives each version of a skill its own address, `/v1/skills/{skill_id}/versions/{version}`. A `GET` on it is GetVersion, which retrieves the version. A `DELETE` on the same path is DeleteVersion, which deletes it.

```http
GET    /v1/skills/{skill_id}/versions/{version}
DELETE /v1/skills/{skill_id}/versions/{version}
```

The shorter path, `DELETE /v1/skills/{skill_id}`, is DeleteSkill and deletes the skill, so the `/versions/{version}` suffix matters here. Both version calls need an `anthropic-version` header such as `2026-10-21` and an API key. The Skills API is out of beta and takes no beta header.